**I've been filling in the `.env` for our Zoom Contact Center project, and my understanding is that the access token isn't one of the standard keys. Have I got that right?**

Yes. The contact-center skill in the Zoom plugin, found under `partner-built/zoom-plugin` in Anthropic's knowledge-work-plugins repository, puts `ZOOM_ACCESS_TOKEN` in a separate group called runtime-only values. The same group includes the contact/session IDs that Zoom Contact Center runtime APIs issue. Neither appears among the nine standard `.env` keys. The OAuth settings that do belong to the standard list are `ZOOM_CLIENT_ID`, `ZOOM_CLIENT_SECRET` and, for the user OAuth flow, `ZOOM_REDIRECT_URI`.